**Giving guidance after a Claude Code cloud task has started**

Sometimes a task that seemed fully specified turns out, partway through, to need direction from the person who assigned it. In Claude Code this can happen with a cloud session, where Claude works independently on a GitHub repository in an isolated virtual machine and creates a pull request when done. If the need for steering is obvious beforehand, a local session in Claude Desktop, the terminal, or an IDE is worth considering from the start. When the realization comes mid-task, the recommended step is to use "Open in CLI".